An engineer at a freight company has just received a key for the Claude API. She wants a shell script that summarizes each night's delivery exceptions, and she is unsure where the key belongs: the URL, the JSON body or somewhere else.

On a raw HTTP request, the Claude API takes the key in the `x-api-key` header, which is how the request authenticates. She exports the key as an environment variable once, then references it in cURL with `-H "x-api-key: $ANTHROPIC_API_KEY"`. The double quotes let the shell substitute the value.

```bash
export ANTHROPIC_API_KEY="your-api-key"

curl https://api.anthropic.com/v1/messages \
  -H "Content-Type: application/json" \
  -H "x-api-key: $ANTHROPIC_API_KEY" \
  -H "anthropic-version: 2026-10-21" \
  -d '{
    "model": "claude-opus-5-6",
    "max_tokens": 16000,
    "messages": [{"role": "user", "content": "Summarize: 3 late trucks, 1 damaged pallet."}]
  }'
```

If her key is scoped to the whole organization, this request also needs an `anthropic-workspace-id` header with a `wrkspc_...` ID.